**Linux config paths for Claude Desktop on 3P?**

There are two. Claude Desktop on third-party (3P) reads its managed configuration on Linux from the file `/etc/claude-desktop/managed-settings.json`, in which you write values as JSON. It reads the local (user) configuration from the directory `~/.config/Claude-3p/configLibrary/`, which the in-app configuration window writes to.

If both are in use and the managed file sets any key other than the app-behavior keys listed for the product, the managed configuration takes effect and the app ignores locally written values.